**Q: I set `OTEL_LOG_TOOL_DETAILS=1` expecting to see the full hook config in Claude Code's hook telemetry, and `hook_definitions` still isn't there. What am I missing?**

That variable is only one of two requirements. The `hook_definitions` attribute, which holds the hook configuration serialized as JSON, appears only when detailed beta tracing is enabled and `OTEL_LOG_TOOL_DETAILS=1` is set as well. With just one of them on, Claude Code omits the attribute.

Also check that you're looking at the right OpenTelemetry events. `hook_definitions` is an attribute of `claude_code.hook_execution_start` and `claude_code.hook_execution_complete`, and the same two conditions apply to both. Without it, those events still identify the hook through `hook_name`, the full name including the matcher, such as `"PreToolUse:Write"`.